**My skill's frontmatter calls it `invoice-helper`, but I keep the files in a folder called `billing`. Does that matter to Terraform?**

It matters for the `path` values. The Anthropic Terraform provider's `anthropic_skill` resource publishes a folder of files, and each `file` block's `path` is the file's location inside the skill. All paths must start with one top-level folder, `SKILL.md` must sit directly in it, and the folder's name must match the `name` in the `SKILL.md` frontmatter. Where the file lives on disk goes in `source`, which is a separate argument:

```hcl
file {
  path   = "invoice-helper/SKILL.md"
  source = "billing/SKILL.md"
}

file {
  path   = "invoice-helper/rules.md"
  source = "billing/rules.md"
}
```